Debugging a Claude API integration in Ruby often means viewing an object, converting it, or checking it against another. The Anthropic Ruby SDK supports each step. Instances and classes pretty-print, `#to_json`, `#to_yaml`, `#to_h` and `#deep_to_h` are among the helpers, and responses with matching values compare as equal with `==`. All of this is available on parameter objects as well as responses, because their shared ancestor, `Anthropic::Internal::Type::BaseModel`, provides it.